**Shaping the Claude Code terminal interface**

Much of what Claude Code draws in the terminal is configurable through settings keys. Every key in this passage can go in any settings file: the user file `~/.claude/settings.json`, the project file `.claude/settings.json`, the local file `.claude/settings.local.json`, or managed settings that an organization deploys.

The renderer is the broadest choice. `tui` selects either the fullscreen or the classic terminal renderer. Fullscreen rendering has mouse-wheel acceleration, which `wheelScrollAccelerationEnabled` can turn off; that key concerns fullscreen rendering specifically.

Color comes from two separate keys. `theme` picks the interface color theme, which may be built-in or custom. `syntaxHighlightingDisabled` turns off syntax highlighting in diffs and code blocks.

Below the prompt sits the status line. Its content comes from a command that you supply through `statusLine`, which Claude Code runs to render the line.

While a turn runs, Claude Code shows a spinner with a verb and rotating tips, and both can be customized. `spinnerVerbs` adds verbs to the ones shown or replaces them. `spinnerTipsOverride` offers the same two options for tips: add your own to the rotation, or substitute them for the built-in set.

Two more keys affect the terminal application around the session. The `/rename` command and the `--name` flag can change the terminal tab title, and `terminalTitleFromRename` is the key that stops them from doing so. Terminals that support a progress bar can have it hidden with `terminalProgressBarEnabled`.